A junior associate at a law firm is short on time. Claude has rewritten three clauses in Word, the wording looks clean, and he is tempted to email the contract to the other side unread.

That is one of the uses Claude for Word is not recommended for. There are four:

* Final client deliverables or counterparty sends without human review.
* Litigation filings or audit-critical documents without verification.
* Replacing legal or financial judgment.
* Documents containing highly sensitive or privileged data without proper controls.

Three of these name a missing safeguard: review, verification, or controls. For his contract, the associate can use tracked changes mode, in which Claude's edits land as revisions in Word's native review pane with the original text shown as a deletion and the new text as an insertion. He reviews every edit before accepting it, and the legal judgment on the clauses stays with the lawyers.